Mei designs the chat screen for a timetable app. Before drawing mock-ups, she asks her developer what users will see first when Claude works on a hard question: the working-out or the answer.

Extended thinking on the Claude API has Claude reason in a thinking block before it writes its final response. The Claude Cookbook's streamed example, using the Anthropic Python SDK, shows the order. It sent a five-talk scheduling puzzle to Claude Sonnet 5.5 with `thinking={"type": "adaptive", "display": "summarized"}` and `output_config={"effort": "xhigh"}`. The thinking block streamed first and finished as a 777-character summary. The text block with the three valid orderings streamed next, and then the message completed.

Mei can place the reasoning area above the answer. She also needs a layout without it, because Claude Sonnet 5.5 may decide a prompt needs no thinking, most likely on easy prompts and at lower effort.